Windsurf was at first afraid that people would try its Claude-powered coding platform as a novelty or demo. After looking at its data, the company said it was seeing very high retention, with users coming back daily. Anthropic's case study adds that some users were dropping their existing IDEs to use Windsurf full-time. "We hoped to get there someday, but perhaps not on day two," said Windsurf's Anshul Ramachandran.